**Running tools for work you have already claimed**

If your code has claimed a session in a Claude Managed Agents (beta) self-hosted environment and only needs to run its tool calls, you supply the tools yourself and can limit how many calls run at once. The list goes in `tools` (Go: `Tools`). The limit is the option also found on `EnvironmentWorker`, the end-to-end worker helper: `max_concurrent_calls` in Python, `maxConcurrentCalls` in TypeScript, `MaxConcurrentCalls` in Go. The helper that takes both is the session tool runner: `client.beta.sessions.events.tool_runner()` (Python), `client.beta.sessions.events.toolRunner()` (TypeScript) or `client.Beta.Sessions.Events.NewToolRunner()` (Go).